A long session in a screenplay-structure tool has two turns on Claude Fable 5.1, then one on Claude Opus 5.5. The developer assumes the detour wiped the earlier plot reasoning and starts writing code to regenerate it.

The reasoning is still there. Claude Opus 5.5 can't read Claude Fable 5.1's thinking blocks (returned reasoning), so the Claude API dropped them for that one request. The API never changes the messages, though, and a dropped block doesn't count as a change to the conversation. Under preserved thinking, both models' blocks stay valid.

When the fourth turn goes to Claude Fable 5.1 with the full history, it reads its own two blocks again, and it also reads the block that Claude Opus 5.5 produced. Only one thing makes the loss permanent: code that removes the thinking blocks. The tool should keep them all.